Given a stored ID like `sesn_011CZxAbc123Def456`, a Python program can look up that Claude Managed Agents session and read its status and usage from the returned object. The beta SDK method for this is `client.beta.sessions.retrieve`, with the ID passed as `session_id`. For an overview across sessions instead of details on one, call `client.beta.sessions.list()`.

```python
saved_id = "sesn_011CZxAbc123Def456"
details = client.beta.sessions.retrieve(session_id=saved_id)
print(details.status, details.usage)

all_sessions = client.beta.sessions.list()
```